`.fallbacks(BetaFallbacksParam::Default)` turns on server-side refusal fallbacks, a beta feature of the Claude API, in the Rust SDK (also in beta). The setter belongs to the `MessageCreateParams` in `anthropic::types::beta::messages` and is paired with `.add_beta("server-side-fallback-2026-07-01")`. The request is then sent through `client.beta().messages()`.

```rust
use anthropic::types::beta::messages::{BetaFallbacksParam, BetaMessageParam, MessageCreateParams};

let params = MessageCreateParams::new("claude-opus-5-6", [BetaMessageParam::user("Hello")], 16000)
    .add_beta("server-side-fallback-2026-07-01")
    .fallbacks(BetaFallbacksParam::Default);
let message = client.beta().messages().create(params).await?;
```